**Making a Claude API agent faster or cheaper, measured by evals**

Speed and spend each have their own eval-based method on the Claude API. A developer looking for the quickest agent configuration that does not fall below a required accuracy can try every latency lever against a real eval, which is the approach of the November 2026 Claude Cookbook guide "Latency Optimization on the Claude API." A developer who needs frontier-model agents at production cost can apply the cost levers individually, as the August 2026 guide "Cost Optimization on the Claude API" does.